**Managed agents in production**

Managed agents on Claude Platform, agent loops that run on Anthropic's infrastructure, suit long-running production tasks that touch files. A file share cleanup is one example. The agent reads a spec of the target directory structure, walks the messy incoming folder, moves files into the right project folders, archives duplicates and zero-byte files, and flags anything it can't confidently place. One session, a single run of the agent, can last minutes against thousands of files while the app streams the agent's activity live.